**Querying DHS aggregate indicators from an AI tool**

An AI tool that needs survey-based population, health, or nutrition figures can draw them from the public aggregate-indicator API run by The Demographic and Health Surveys (DHS) Program. The connection to that API is supplied by an MCP, meaning a Model Context Protocol integration that gives AI tools a set of callable tools. On the Claude marketplace, this MCP appears under the name Demographic and Health Surveys, with an "Add to Claude" link.